**Q: Porting Claude API code from Python to TypeScript. What happened to `APIStatusError`? I assumed the base classes were the same.**

They overlap only in part. `APIError` is a base exception class in both the Python and TypeScript SDKs for the Claude API, but of those two SDKs only Python has `APIStatusError`. Python code commonly uses `except anthropic.APIStatusError` to handle any non-2xx HTTP response that a more specific clause did not catch. In the TypeScript port, the general case at the end of your checks is `instanceof Anthropic.APIError`. One detail matters when you make that swap: the TypeScript `APIConnectionError`, raised for network failures, is a subclass of `APIError`, so test for it first.